An IT coordinator at a school district has been asked which actions on whole documents Claude would have available if staff connected their document workspace to it. She wants exact tool names for her notes.

The Zoom Canvas listing on the Claude marketplace publishes its tools by name. The file tools in that list include:

- `canvas_create_file`
- `canvas_delete_file`
- `canvas_file_search`
- `canvas_get_file_metadata`
- `canvas_list_all_file_children`

The listing also includes a tool named `canvas_get_spec`. It gives tool names only, with no individual descriptions, so the coordinator can record the names but not their parameters. The listing's general description says that connecting Zoom Canvas to Claude lets users create, find, edit and share documents without leaving the conversation, and that Claude can organize files and pages.